Receipts photographed into an expense app come back from Claude in a fixed, machine-readable shape. The app's developer added a boot-time call to speed up the first receipt, saw it rejected, and deleted the whole output settings object to make it pass.

That removed too much. The boot-time call is a Claude API prompt cache pre-warm (`max_tokens: 0`, which writes the cache and bills no output tokens), and the two fields of `output_config` behave differently in it. Setting `output_config.format` causes `invalid_request_error`, so it has to go. `output_config.effort` is accepted and should stay, set to the same value as the real receipt requests. Effort is rendered into the prompt, so a different value can write a cache entry that real traffic never hits.

```python
# Python SDK; real traffic here uses effort "high"
client.messages.create(
    model="claude-opus-5-6",
    max_tokens=0,
    thinking={"type": "adaptive"},
    output_config={"effort": "high"},   # effort kept, format omitted
    system=[{
        "type": "text",
        "text": RECEIPT_RULES,
        "cache_control": {"type": "ephemeral"},
    }],
    messages=[{"role": "user", "content": "warmup"}],
)
```